`EnvironmentWorker` in the Claude Managed Agents (beta) SDK runs sessions for a self-hosted environment, but it registers no handlers for SIGTERM or SIGINT. Cancellation has to come from your code, and where depends on deployment. A worker running as its own process is canceled from a signal handler that you write. A worker inside a webhook server is canceled from that server's own shutdown hook and must not take over the server's signals.